**If I ask a member to re-save their instructions, will they reappear in the Claude Compliance API's user preferences endpoint? Right now it shows nothing for them.**

Not if their instructions are being withheld. Since January 5, 2027, the Compliance API's user preferences endpoint, which is in beta, withholds saved instructions for some members in two groups: those who were part of a domain claim, and those who started moving their personal account's data into an organization. Affected members appear to have no instructions, and that stays true even after they save new ones.

An empty result from this endpoint therefore doesn't prove that a member never saved instructions. Avoid reporting it that way for members in either group.